If one domain name appears both as permitted and as blocked in a Python Agent SDK sandbox, sandboxed processes can't reach it, because the block wins. The blocking list is `deniedDomains`, and the list of names reachable with no approval step is `allowedDomains`. Both are lists of strings in `SandboxNetworkConfig`, and both start out empty. The check looks at the hostname being requested, with no TLS inspection by default, which leaves a potential bypass through domain fronting.

```python
network = {
    "allowedDomains": ["example.com"],
    "deniedDomains": ["example.com"],  # takes precedence
}
```